Dmitri is demonstrating Claude on Amazon Bedrock to coworkers from a Python notebook. The reply arrives live, but it runs down the screen as a narrow column, with fragments such as "The" and "XenonLin" each on a separate line.

The cause is Python's `print` function, which adds a newline automatically after every call. Bedrock's `converse_stream` function delivers text in small chunks inside `contentBlockDelta` events, so printing each chunk the default way breaks the sentence at every chunk boundary. Passing `end=""` removes that automatic newline, and the streamed text then appears more naturally:

```python
response = client.converse_stream(messages=messages, modelId=model_id)

for event in response["stream"]:
    if "contentBlockDelta" in event:
        chunk = event["contentBlockDelta"]["delta"]["text"]
        print(chunk, end="")
```